`workflows.predefined_agents` and `subagents.predefined_agents` do not follow updates made to the agents they list in Claude Managed Agents (beta). When a listed agent gets a new version, the agent that lists it goes on using the listed version. Moving it forward takes a second `agents.update()` call, this time on the listing agent, which sends the list again. In that resent list, the entry names either the new version or no version.